The "next workflow" item closes the final report of `/claude-api hillclimb`, the loop that repeatedly changes a Claude-powered app and re-runs a fixed eval. It applies when the goal chosen for the run was neither cost nor latency, yet one of them still matters to the user. For spend, the report names `/claude-api cost-optimize`; for speed, it names `/claude-api latency-optimize`. Either one reuses the hill-climb's eval to check that quality holds.